**Why Claude Sonnet 5.5 or Claude Haiku 5.5 may ignore relayed user words**

When an application relays its user's words through a system message following tool results, Claude Sonnet 5.5 and Claude Haiku 5.5 can disregard them as a prompt injection. Who the text comes from decides where it goes in a Claude API tool loop. Words the user typed generally belong in the user message, as a text block after the last `tool_result`. An updated value that originates with the operator (the developer running the application) may instead be sent in a message with `role: "system"`, provided the model accepts system messages mid-conversation.